**Q: Why would Claude Code say "Not uploading this working tree" when I start a cloud session? Did some of my files get sent anyway?**

Nothing was uploaded. Claude Code gives this refusal when it uploads a local repository, either for a cloud session or for an ultrareview (cloud review) of a branch, and the upload can't follow a git setting that decides which attribute rules apply to your files. The settings involved are `core.ignoreCase`, `core.attributesFile` and `attr.tree`.

The refusal is protective. Git can transform a file before storing it, as when a clean filter encrypts it. If the upload missed such a rule, that file could reach the cloud exactly as it is on disk, so Claude Code stops the upload entirely.